`AskUserQuestion`, a built-in Claude Code tool, and MCP tools marked `requiresUserInteraction` both require user interaction, so no permission mode auto-approves them, not even `bypassPermissions`. The same holds for three other things: the first file transfer from your computer to each supporting connector other than Google Drive, Gmail, and Microsoft 365; the cross-session messaging safeguards; and subscriptions to MCP events.